You can hand Claude a long task on desktop, step away, and later look at its progress from the web or Claude Mobile, where your plan offers Cowork there. The work continues in the background in the meantime, and opening the session on any surface shows how far it has come. This is how Claude Cowork sessions in the cloud behave, unlike local sessions, which may end when the desktop app closes or the computer sleeps.